**Briefing: Brex Data & Analytics and Claude Code, October 2025**

**Team.** Sumeet Marwaha, Head of Data & Analytics at the finance platform Brex, described his team's work with Claude Code, Anthropic's agentic coding solution, for an Anthropic article dated October 30, 2025. The team's goal was to make data accessible to everyone at Brex, not just SQL experts.

**Brex Explorer.** The team built a text-to-SQL interface, meaning one that turns ordinary language into a database query, powered by Claude Code and MCP servers. A sales manager could ask in plain text: "How many customers exist with over $10 million in their Brex account in Jacksonville, Florida and were onboarded in the last year?" Brex Explorer translates the query, runs it and summarizes the results.

**AI data engineering agent.** A second tool opened specialist tasks to any engineer. Adding data tables, with all the necessary file edits and test configurations, previously required specialized knowledge. Marwaha's estimate of the effect: "It's like a 4x speed increase across maybe 2x more people that are contributing."

**Adoption.** At the time of the article, Claude Code had seen 50% adoption across the org. Marwaha hoped to reach 100% by month's end; that figure was a hope, not a reported result.

**Plans.** The Data team was preparing to take on previously untouchable projects, such as analyzing trillions of credit card transaction itemization data points, work too tedious to justify before Claude Code made it feasible. It was also developing role-specific agents, one of them to power RevOps tasks. Elsewhere at Brex, the Product AI team envisioned documentation that updates itself automatically, with context that remains decentralized yet accessible.